**Decision guide: matching a need to an Emem feature**

Emem is a memory plugin for AI agents in the Claude marketplace. The entries below pair a need with the capability that Emem's listing claims for it.

- **A fact about a location is needed.** Ask the world fact agent, the part of Emem that takes questions about any place.
- **A figure has to be verifiable by a different agent.** Cite it by its token. The listing says each number is cited by a token, a reference that another agent checks offline.
- **Material should remain with one account.** Notes, files and observations stay private to the user's account, the listing says.
- **A file should not be sent.** Leave it on the local machine. Emem's listing says files can remain there with only their tokens sent.
- **Colleagues or outside collaborators need the same sources.** Share them. The listing names two audiences for shared sources, the user's organisation and its partners.
- **Changes at a location matter over time.** Have Emem watch that place for change.
- **One agent should pick up what another started.** Hand the work between agents, which the listing includes among Emem's capabilities.

One more choice comes at connection time, because that is when users sign in to Emem. The available methods are a company's single sign-on, GitHub, Google and a passkey.

Tokens appear in two of the entries above and do a different job in each. For numbers, a token is the citation that a second agent checks offline. For files kept on the user's machine, the token is the only thing that is sent.